Two SDKs use a method to limit an Enterprise Frontier Safeguards (EFS) bucket listing to chosen customers: Java calls `.addUserProfileId()` and Rust calls `.user_profile_ids()`. The CLI takes `--user-profile-id`. Elsewhere it is a named parameter, written `UserProfileIDs` in Go, `UserProfileIds` in C#, `userProfileIDs` in PHP, and `user_profile_ids` in Ruby, TypeScript and Python. Every form sets the `user_profile_ids[]` filter on the Admin API's External Storage list.